The `version` field in a Claude Code plugin's `plugin.json` manifest has three parts, MAJOR.MINOR.PATCH, and the plugin-dev plugin's manifest reference assigns a meaning to each. MAJOR is for incompatible API changes and breaking changes. MINOR is for new functionality that stays backward-compatible. PATCH is for backward-compatible bug fixes. Among the reference's examples, `"0.1.0"` signals initial development and `"1.0.0"` is the first stable release.

```json
{
  "version": "1.0.0"
}
```